Shops on a print-on-demand platform have a storefront nickname, a registered business name and a contact email. The developer adding Claude-written product blurbs is registering each shop with Anthropic. He isn't sure which name to send, and he can't find anywhere to put the email.

The record he is filling in is a Claude Platform user profile. Its `name` field is optional, but when it is sent it should hold the end customer's real-world name. For a company, that is the legal name if he knows it, so the registered business name belongs there and the nickname doesn't. For any name that he can't share, he omits `name` and sends `external_user_details.name_hash` instead.

He can't find an email field because a user profile has none for the address itself. He computes a hash of the address and sends it as `external_user_details.email_hash`.